A developer-tools lead rolls out plugins to her engineering department. After the team updates Claude Code, a plugin that had been switched on but never loaded starts running, and its hooks fire.

Claude Code 2.1.326 changed how such plugins are treated. Previously, an enabled plugin could be refused because a display field in its `plugin.json` file was malformed. From this release, those plugins load, and their hooks and MCP servers load with them. A plugin that looked dormant only because of that flaw is now active.

Anthropic's changelog for 2.1.326 says that administrators should check the plugins they deploy. For her, that means going through the enabled plugins and confirming that she wants each one, including its hooks and MCP servers, running on her team's machines.